Thread lifetime in the Claude Messages API's message threads beta is described by two numbers. An application should plan for a thread, the conversation that the API keeps between requests, to expire 5 minutes after the last response that the API stored. The API also deletes every thread no more than 1 hour after its last use. The application keeps the full conversation itself, since threads are best-effort.